**What follows a `user.tool_confirmation`**

A `user.tool_confirmation` event decides a paused tool call in Claude Managed Agents (beta), and its `result` determines what happens next. With `"allow"`, the tool runs. If it is a custom tool, your application runs it and sends the result. With `"deny"`, the tool does not run, and the agent gets a tool result stating that the call was rejected, along with your `deny_message`. The session continues after you have resolved every blocking call.